**Code review: removing `cache_control` after adopting message threads**

*A teammate's pull request deletes all our caching settings. His reasoning is that the Claude API now holds the conversation server-side, so caching comes along for free. Should I approve it?*

Don't approve it. Message threads (beta, header `message-threads-2026-08-12`) keep a conversation on the server for a short time so that later requests send only the new messages. Storing the conversation and caching the prompt are separate things, and a thread does not cache the prompt for you. Prompt caching behaves just as it does on a Messages API request with no `thread` parameter: the developer decides where the cache breakpoints go, either with a top-level `cache_control` or with `cache_control` on individual blocks. Keep the caching settings in the threaded code.